**Truncated turns and runaway loops in the tool runner**

*Two worries from a newcomer to Claude agents. What if one turn gets cut off because my token limit was too low? And what stops the SDK's tool runner from looping on and on?*

Both have answers inside the runner, which is the beta Claude SDK helper that repeats the tool-calling cycle for you. It supports per-turn retries and parameter changes, so when a turn comes back truncated you can raise `max_tokens` and re-run that turn.

For the second worry, set `max_iterations`, which bounds the whole loop. One SDK detail: in Ruby, turns where you take over and send tool results yourself with `runner.feed_messages` aren't counted by `max_iterations`, so count those in your own code.